`MemoryPrefix` is one of the two entry types that `client.beta.memory_stores.memories.list(store_id, ...)` returns in the Claude API Python SDK. It has `type: "memory_prefix"`, carries just a `path`, and stands for a directory-like node when a Claude Managed Agents memory store is listed hierarchically. The other entry type is `Memory`, with `type: "memory"`, which is an actual text file in the store. A single listing can mix both. Memory stores, the workspace-scoped text collections that persist across agent sessions, are in public beta.